Two questions come first when designing a reusable capability for Claude: can its code reach the network, and can it add packages? No single answer holds everywhere. In Claude Code the network is fully open and packages should be installed locally only. Through the Claude API the network is closed and nothing can be installed at run time. On claude.ai, user or admin settings determine how much network is available. These differences are the runtime environment constraints of Agent Skills, and a Skill has to be built around the ones that apply where it will be used.